# Troubleshooting: a remote MCP tool times out in the Claude app

**Symptom.** Accountants using the Claude app on the web ask Claude to email this month's invoices. Claude calls `send_invoices` on a remote MCP server, the job needs about 10 minutes, and the call times out. Adding progress updates, the short messages a tool sends to say how far along it is, doesn't solve the problem.

**Cause.** For remote MCP servers, the Claude app on the web and desktop ends a tool call's allowance at four minutes of total time. Ten minutes of sending can't fit in one call, however often the tool reports.

**Fix.** Turn one long call into a series of short ones by changing three things in the tool.

- *Return early.* Have `send_invoices` stop and hand back a result before the four-minute mark, even though invoices are still unsent.
- *Describe the remainder.* The result is how Claude learns that the job is incomplete. Say what is done and what comes next, for instance: "Some invoices are sent and others remain. Call this tool again to continue."
- *Resume.* On the next call, the tool should pass over invoices it already emailed and begin with the first unsent one.

**If it still misbehaves.**

| What you see | What to check |
|---|---|
| The call still times out | Whether the tool returns before four minutes are up |
| Work is left undone after the first call | Whether the result states what is left and asks for another call |
| The same invoices go out twice | Whether the tool skips finished work |

**Related case.** A timeout in Claude Code has a different cause. Claude Code limits the gap between progress updates, so regular updates are the remedy there.